**Showing readable tool labels and icons with the TypeScript Claude Agent SDK**

An interface that displays tool calls can show human-readable labels in place of raw wire names. Since release 0.3.179, the Claude Agent SDK for TypeScript has supplied such names in a sidecar on assistant messages, and release 0.3.181 added an `icon_url` filled from MCP (Model Context Protocol) server directory metadata. The sidecar is optional, so a message may lack it. Its name is `tool_use_meta`.